**Q: We set `autoModeEnabled` to `false` and our people work in Manual mode, so nothing automated is checking Claude's shell commands, right? We're on Claude Desktop on 3P with Claude Platform on AWS.**

That isn't right from Claude Desktop 19.39161.1 onward. In those versions, a session in the Claude tab that runs in **Manual** mode asks your inference provider, here Claude Platform on AWS, to review two things: the shell commands that Claude wants to run and the sub-agents that Claude starts. This happens even where `autoModeEnabled` is `false`, so that key doesn't control it. You also won't find another switch, because no Claude Desktop setting turns the review off.